**Recall after migrating a code-review harness to Claude Sonnet 5**

Recall, the share of real bugs that a reviewer reports, might be lower at first when a code-review harness (the prompts and pipeline around the model) built for an earlier model is pointed at Claude Sonnet 5. The probable explanation lies in the harness and not in weaker capability. Claude Sonnet 5 might dig through the code with equal thoroughness, spot the bugs, and then withhold those that it determines fall short of the bar set by the review prompt.